**Continuing reasoning that ran out of tokens (Claude API)**

On a hard request, Claude's thinking can consume the entire `max_tokens` allowance, which covers both thinking and text, so nothing is left for an answer. A developer in this position may want Claude to pick up the reasoning already under way in a follow-up request. The Claude API feature that lets the same reasoning continue across requests is Resumable Messages.